A developer at a language-learning app starts sketching a small web server that would publish SPIRE's signing keys, so that Anthropic can verify the tokens of a lesson generator that calls the Claude API.

The SPIRE OIDC Discovery Provider already does this job. It is a standalone helper that links a SPIRE trust domain to standard OIDC. It publishes `/.well-known/openid-configuration` along with a JWKS (JSON Web Key Set) endpoint for the trust domain's JWT signing keys. Once it runs, a JWT-SVID, the signed token that SPIRE issues to a workload, validates like any other OIDC token.

The provider's `domains` list sets the serving host, and the provider must reach SPIRE Server's API socket:

```text
domains = ["oidc-discovery.prod.example.com"]
```

The developer then registers the discovery URL as a federation issuer in Anthropic's Workload Identity Federation.